Claude needs a way to say that it has nothing left to do until a slow tool finishes. With async tools on the Claude Messages API, it does so by calling a tool that your application answers later, so the waiting happens on your side. You declare a longest wait, which the API tells Claude, and your own code must end the wait at that point because nothing on the API side enforces it. Add this entry, the wait tool of type `wait_20261101`, to the same `tools` list as your custom tools:

```json
{"type": "wait_20261101", "name": "wait", "max_wait_seconds": 600}
```